**Types beyond files and shell commands**

Tomasz maintains an activity timeline for his team's internal agent. File and shell calls display properly, but every other built-in tool falls into an untyped "other" bucket that he parses by hand.

In the TypeScript Agent SDK, the `ToolInputSchemas` union of built-in Claude Code tool inputs covers those calls too. It is exported from `@anthropic-ai/claude-agent-sdk/sdk-tools`, and its members include these groups:

- **MCP:** `McpInput`, `ListMcpResourcesInput`, `ReadMcpResourceInput`, `ReadMcpResourceDirInput`, `RefreshMcpToolsInput`
- **Tasks:** `TaskCreateInput`, `TaskGetInput`, `TaskListInput`, `TaskStopInput`, `TaskUpdateInput`
- **Cron:** `CronCreateInput`, `CronDeleteInput`, `CronListInput`
- **Plan mode and worktrees:** `EnterPlanModeInput`, `ExitPlanModeInput`, `EnterWorktreeInput`, `ExitWorktreeInput`
- **Others:** `ArtifactInput`, `ProjectsInput`, `PushNotificationInput`, `RemoteTriggerInput`, `ReportFindingsInput`, `ScheduleWakeupInput`, `ShowOnboardingRolePickerInput`, `WorkflowInput`

Tomasz imports the types for each timeline row he wants to build:

```typescript
import type {
  McpInput,
  TaskUpdateInput,
  CronCreateInput,
  EnterWorktreeInput,
} from "@anthropic-ai/claude-agent-sdk/sdk-tools";
```